Organization settings > Members, in the Claude Enterprise admin console, is where administrators go to enable Claude Code for their users. On legacy seat-based plans, this means assigning Premium seats, the seat type that includes Claude Code. Members with the Admin role or above can change a member's seat type on those plans. Purchasing more seats is limited to Owners and Primary Owners.